Setting timeouts on Anthropic's Ruby client became possible on 2025-04-08, when configurable timeouts were added as a client feature. A developer inspecting outgoing requests from that release would also have found a new header, `X-Stainless-Read-Timeout`, which the client had started to send. Both client changes shipped in the alpha version 0.1.0-alpha.1 of the Anthropic Ruby SDK.